**The provider we use to reach Claude doesn't support server-side refusal fallbacks. Do I need to hand-roll a retry loop in Ruby?**

No, the Anthropic Ruby SDK can perform the retry for you. On providers without server-side support, leave the `fallbacks` parameter out of your requests and create the client with a middleware option:

```ruby
middleware: [Anthropic::BetaRefusalFallbackMiddleware.new([{model: ...}])]
```

Replace the `...` with the fallback model's ID as that provider names it. The middleware then retries a refused request on the fallback model.

One more piece is required. Create one `Anthropic::BetaFallbackState.new` per conversation and pass it as `request_options: {fallback_state: state}` on each `client.beta.messages` call in that conversation.